**Fewer reverts at more than seven times the change volume**

Across the Claude Code CLI and the Claude apps, Anthropic landed more than seven times as many changes while reverts (the undoing of a change that had already landed) dropped by about two thirds. Those figures are Anthropic's own. They appeared on December 8, 2026, in a piece explaining how the company picks out the changes that require a human reviewer. Its title refers to the growth in pull requests: "Our PRs doubled every 45 days. Here's how code review kept up."